**First drafts of asylum applications, eviction answers and petitions**

An eviction answer, a protective order petition or an asylum application can each get its first draft from a single command in Anthropic's plugin for law school clinics (legal-clinic, in the GitHub repository anthropics/claude-for-legal). Practice-area templates and formatting that is aware of the jurisdiction shape the result, and the coverage extends beyond forms to every clinic document. Students analyze the draft and a supervising attorney reviews it. The command is invoked like this, and `skills/draft/SKILL.md` holds its complete workflow:

```
/draft [document type]
```